**Our GitHub org has dozens of repos and new ones appear monthly. Must I list each one in the Claude Tag Bundle by hand?**

Not if write access is what you want. An `owner/*` entry, such as `acme/*`, names every repository that the GitHub App reaches in the GitHub organization `acme`. It also covers repositories the App comes to reach in that organization later, so the entry keeps up as the App's reach grows.

The limit is which list accepts it. Only the Bundle's write access list, `repositories`, takes `owner/*`. For the read-only list, `read_only_repositories`, you name repositories individually as `owner/repo`. This applies to the Claude Tag API, which is in beta and restricted to Claude Enterprise organizations.